**Amazon Bedrock Converse API and Claude Desktop Auto mode checks**

The Converse API doesn't pass the model provider's Auto mode review through. This matters for Claude Desktop deployments on an LLM gateway that forwards to Amazon Bedrock, because there the provider behind the gateway reviews Claude's actions in Auto mode by default and returns a decision, called a verdict, on each one. Such a gateway has two working alternatives. It can send requests in Bedrock's InvokeModel format, or it can send them to an endpoint that implements the Anthropic Messages API, such as Amazon Bedrock Mantle.